**Update a Vault with curl on the Claude API**

The Update a Vault endpoint of the Claude API (`POST /v1/vaults/{vault_id}`, Managed Agents beta) can be called with curl against `https://api.anthropic.com`. This request authenticates with an API key sent as a bearer token, names the vault through `$VAULT_ID`, and sends a JSON body that sets the name and one metadata key. A vault stores credentials for agents to use during sessions.

```bash
curl https://api.anthropic.com/v1/vaults/$VAULT_ID \
    -H 'Content-Type: application/json' \
    -H 'anthropic-version: 2026-10-21' \
    -H 'anthropic-beta: managed-agents-2026-04-01' \
    -H "Authorization: Bearer $ANTHROPIC_API_KEY" \
    -d '{
          "display_name": "Example vault",
          "metadata": {
            "environment": "production"
          }
        }'
```